# Case study: one key for two Claude Platform organizations

A software company runs two Anthropic organizations on Claude Platform, one for its consumer app and one for its internal tools. Each has three workspaces. The infrastructure group wants customer-managed encryption keys (CMEK), in which a key held in the company's key management service (KMS) wraps the data keys that encrypt stored data. It would like to maintain as few keys as possible.

**Counting keys.** On Claude Platform the protected unit is the workspace, and a single key can serve several workspaces. Six workspaces do not call for six keys. Claude Platform on AWS and Claude Models on Google Cloud (Anthropic managed) have the same workspace scope. Claude Enterprise differs, with one key covering the whole organization and no second key allowed.

**Crossing the organization boundary.** Claude Platform and Claude Enterprise both allow a key to be shared between organizations, and a shared key carries each organization's ID. The group settles on one key.

**Picking a host.** The candidates are AWS KMS, Google Cloud KMS, and Azure Key Vault. The group chooses the one it already operates and notes in its budget that the provider might charge for the key.

**The slip.** The engineer who creates the key records only the consumer app's organization ID. When the internal tools administrator clicks **Verify**, Anthropic's check fails, because the key lacks that organization's ID.

**The fix.** The engineer adds the second ID. Whether an ID belongs in a key policy condition, a label, or a tag depends on the KMS. Claude Platform on AWS handles this binding differently: its key policy names the customer's AWS account instead of an organization ID.